A crowdfunding platform written in TypeScript starts an agent conversation each time a campaign owner asks for a funding analysis. The developer hunts through the code that opens those conversations for a place to add spreadsheet know-how and the company's own analysis method.

The place is the agent definition. In Claude Managed Agents, attached skills (reusable resources that supply domain expertise) are set at `agents.create()`, next to `name`, `model` and `system`. With the TypeScript SDK:

```ts
const agent = await client.beta.agents.create(
  {
    name: "Financial Agent",
    model: "claude-opus-5-6",
    system: "You are a financial analysis agent.",
    skills: [
      { type: "anthropic", skill_id: "xlsx" },
      { type: "custom", skill_id: "skill_abc123", version: "latest" },
    ],
  }
);
```

The first entry is Anthropic's pre-built Excel skill, referenced by name. The second is a custom skill, referenced by its Skills API ID. Agent creation uses the `managed-agents-2026-04-01` beta, and a session can have at most 500 skills, counted once across all its agents.